**Different settings for people on a shared Linux machine**

Rafael runs the Linux workstations in a robotics lab. He is hunting for a place to drop an administrator-controlled settings file for each researcher who uses Claude Desktop on third-party (3P).

No such place exists. On Linux the managed source is one JSON file, `/etc/claude-desktop/managed-settings.json`, and there is no per-user managed location.

Per-user configuration goes through the in-app configuration window instead, opened from **Developer → Configure Third-Party Inference…**. The window writes to the user's local directory, `~/.config/Claude-3p/configLibrary/`.

Rafael has to weigh the two. When the managed file sets any key other than those classed as app-behavior keys, the managed configuration takes effect and locally written values are ignored. If researchers need their own configurations, he should leave the managed file out or limit it to app-behavior keys.